# Postmortem: an Admin API key that could not read the Activity Feed

**Setting.** A standalone Claude Console organization on the Claude API, with one engineer wiring up an Activity Feed reader.

**What happened.** The organization already had a Console Admin API key (`sk-ant-admin01-...`), which an organization admin had issued months earlier for the Admin API. The admin turned on the **Compliance API** toggle on the Compliance page of the Claude Console and handed over that existing key. Calls to `GET /v1/compliance/activities` were refused.

**Cause.** The key dated from a time when the Compliance API was off, so it was issued without `read:compliance_activities`. A Console Admin API key receives its Compliance API scopes at the moment of creation and never acquires more. Turning the toggle on did nothing for the old key.

**Fix.** With the Compliance API now on, the admin created a new Admin API key. The engineer exported it under its own name:

```bash
export ANTHROPIC_ADMIN_KEY=sk-ant-admin01-...
```

The Compliance API cURL examples take their key from `$ANTHROPIC_COMPLIANCE_ACCESS_KEY`, so the engineer replaced that reference with `$ANTHROPIC_ADMIN_KEY`. The two names exist so that an Admin API key does not overwrite a Compliance Access Key when both are provisioned.

**Follow-up finding.** The engineer then tried a chats endpoint with the new key and got 403 Forbidden, which is expected. Within the Compliance API, this key type reaches the Activity Feed, plus Safety Cases and Safety Notices if it was created while the Safety Cases API was available to the organization. Endpoints that need another scope reject it.

**Process change.** Enable the Compliance API first and create the key second. Compliance Access Keys share the restriction on later edits: their scopes are immutable, so a change means creating a replacement and deleting the original.